Grant writers at a nonprofit paste links into a drafting tool built on the Claude API. One afternoon someone links a long research report, and that single request uses far more tokens than the ordinary pages before it.

The cause is how the web fetch tool is billed. Fetching has no fee of its own, but retrieved content that enters the conversation context costs standard tokens, and size varies widely:

- An average 10 kB webpage takes about 2,500 tokens.
- A large 100 kB documentation page takes about 25,000 tokens.
- A 500 kB research paper PDF takes about 125,000 tokens.

By these figures, one such PDF equals roughly fifty average pages. The safeguard is the `max_content_tokens` parameter, which protects against fetching oversized content by accident. In the Messages API it goes on the `web_fetch` tool entry, with a limit chosen for the use case and budget.